Charges for Claude Platform on AWS arrive after the usage has happened, on a monthly invoice within your AWS bill, with AWS Marketplace as the billing channel. No prepaid credits are involved, so there is neither a balance to draw down nor a commitment attached to the billing unit. Metering takes place hourly, and the usage is expressed in Claude Consumption Units (CCUs).